**Worked example: PKCE values for Zoom OAuth in Swift**

An iOS app that signs users in with Zoom is a public client: it cannot keep a client secret, so it needs PKCE (Proof Key for Code Exchange). The PKCE guide in the Zoom plugin, found under `partner-built/zoom-plugin` in Anthropic's knowledge-work-plugins repository, gives this Swift function for creating the verifier (a random secret) and the challenge (its SHA256 hash):

```swift
import CryptoKit

func generatePKCE() -> (verifier: String, challenge: String) {
    var buffer = [UInt8](repeating: 0, count: 32)
    _ = SecRandomCopyBytes(kSecRandomDefault, buffer.count, &buffer)
    let verifier = Data(buffer).base64EncodedString()
        .replacingOccurrences(of: "+", with: "-")
        .replacingOccurrences(of: "/", with: "_")
        .replacingOccurrences(of: "=", with: "")

    let data = verifier.data(using: .utf8)!
    let hash = SHA256.hash(data: data)
    let challenge = Data(hash).base64EncodedString()
        .replacingOccurrences(of: "+", with: "-")
        .replacingOccurrences(of: "/", with: "_")
        .replacingOccurrences(of: "=", with: "")

    return (verifier, challenge)
}

KeychainWrapper.standard.set(verifier, forKey: "pkce_verifier")
```

`SecRandomCopyBytes` fills a 32-byte buffer, and that buffer becomes the verifier. CryptoKit's `SHA256.hash(data:)` is then applied to the UTF-8 data of the verifier string. Both results go through the same three replacements to turn standard base64 into its URL-safe form: "+" becomes "-", "/" becomes "_", and "=" padding is dropped.

The final line puts the verifier in the Keychain, where it waits until the token exchange. Keychain is the guide's secure storage for iOS; its Android counterpart is EncryptedSharedPreferences, and a server keeps the value in the session, as in `req.session.pkce_verifier = code_verifier`.

With the verifier stored, the app sends the user to `https://zoom.us/oauth/authorize` with the query parameters `response_type=code`, `client_id`, `redirect_uri`, `code_challenge` and `code_challenge_method=S256`.